# Controlling reasoning in the Claude Messages API

A request to the Claude Messages API (`POST /v1/messages`) has two optional controls over how much work goes into an answer: `thinking` and `output_config.effort`.

The `thinking` parameter is an object whose `type` picks a mode. Under `"adaptive"`, Claude chooses when to think and for how long. Under `"enabled"`, known as manual extended thinking, the caller fixes a budget. The other two types are `"disabled"` and `"between_tools"`. The model determines which of the four it accepts, and it also determines what happens when a request has no `thinking` field.

Manual extended thinking takes `budget_tokens`, the number of tokens that Claude may spend on internal reasoning. The value has a floor of 1,024 and must stay below `max_tokens`. A bigger budget can allow deeper analysis of a complex problem. Thinking tokens are counted against `max_tokens`, so the two numbers are best chosen together. This fragment is valid for a model that accepts the `enabled` type:

```json
{
  "max_tokens": 8000,
  "thinking": {"type": "enabled", "budget_tokens": 4000, "display": "summarized"}
}
```

The optional `display` field exists on the `enabled` and `adaptive` types and decides what the caller sees. With `"summarized"`, thinking comes back normally. With `"omitted"`, the thinking content is redacted, and the response carries a signature that preserves continuity across turns. Its default varies by model.

Effort is set in a separate object, `output_config`. The `effort` field takes one of five levels: `low`, `medium`, `high`, `xhigh` or `max`. A higher level may produce a more thorough analysis, and the cost is a longer wait for the response.